**Closing an MCP working group on purpose**

When the Lead of a Model Context Protocol (MCP) working group believes the group should close, a proposal with a rationale is the first step, and a Core Maintainer can make the same proposal. Proposing is not enough to end the group, because approval must come from a Core Maintainer or a Lead Maintainer. Once proposal and approval are both in place, the result is the working group's retirement.